The Activity Feed in Claude Platform's Compliance API changed how it stores telemetry destination URLs on December 16, 2026. Two activities were affected: `platform_telemetry_destination_created` and `platform_telemetry_destination_updated`. From that date, each began recording only the scheme, the host, and the port (when there is one) of a destination URL, for example `https://collector.example.com`. The change did not reach back in time: activities recorded earlier keep the whole URL.